**Saving the outside counsel review folder as a project**

A project in the Claude desktop app keeps context attached to a working folder. For an outside counsel review in Claude Cowork, the working folder holds the billing guidelines and the matter budget tracker. Saving it as a project means the guidelines, instructions and memory stay attached, so they are still in place when the user reviews the next law firm.